Release freeze is two weeks away for a Go service that writes shift handover notes at a recycling plant. The service imports the Anthropic SDK without `/v2`, and the team assumes that reaching Claude through its Google Cloud project means changing every import first.

That change is not required. Claude Models on Google Cloud (Anthropic managed), the Anthropic-operated API with Google credentials, has a beta Go client on the bare module path as well, from v1.83.0 onward:

```bash
go get github.com/anthropics/anthropic-sdk-go
```

```go
import "github.com/anthropics/anthropic-sdk-go/googlecloud"
```

The client is then created with `googlecloud.NewClient(ctx, googlecloud.ClientConfig{})`. One mistake to avoid is pasting in `github.com/anthropics/anthropic-sdk-go/v2/googlecloud` from an example while the other files stay on the bare path. Mixed paths do not compile, so the project has to use one path for all of its imports, either bare or `/v2`.